Does a long supporting file use up context from the first turn of a conversation? It does not, because Claude reads such additional files only as needed. The same holds for a Skill's main instructions in `SKILL.md`, which stay unread until the Skill turns out to be relevant. What is present from startup is the metadata of all Skills, meaning each name and description. This three-step pattern is how Agent Skills load, and it explains why not every token in a Skill costs something right away.